Rebuilding dependencies is a daily chore for Anil, and Claude Code keeps asking before deleting `node_modules`. His approval script assembles permission rules by hand so the answer gets remembered.

Claude Code can supply those rules. The input to a `PermissionRequest` hook, which runs when Claude Code is about to ask permission, can include an optional `permission_suggestions` array. It holds permission updates that Claude Code suggests for the request, such as adding an allow rule or changing the permission mode. An entry for his Bash call looks like this:

```json
{
  "type": "addRules",
  "rules": [{ "toolName": "Bash", "ruleContent": "rm -rf node_modules" }],
  "behavior": "allow",
  "destination": "localSettings"
}
```

The `updatedPermissions` field of an `"allow"` decision uses the same entries, so Anil's hook can return one as is. Because the array is optional, his script must cope with its absence.